Ingrid runs a small market research agency and has a contractor building Claude agents in PHP. Her wish list has three items: configure where the agent's page fetching gets its URLs, coordinate several agents on a job, and specify the identity an agent runs under. The contractor asks which library version to pin.

All three belong to Claude Managed Agents, and the Anthropic PHP SDK added them over about a week. Version 0.55.0 (2026-10-06) added `url_sources` to the `web_fetch` tool config. Version 0.57.0 (2026-10-09) brought workflows, multiagent configuration and filtering by thread status. Version 0.58.0 (2026-10-14) added `execution_identity` to agents.

Pinning 0.58.0 or later covers the whole list. The contractor then sets `url_sources` in the `web_fetch` config and `execution_identity` on the agent.